The base URI of an MCP App, an interactive interface displayed within Claude's conversation, stays on the app's own origin. The content security policy declaration in `_meta.ui.csp` can allow outside origins through `connectDomains`, `resourceDomains` and `frameDomains`, but it cannot move the base URI. The field that Claude ignores in that object is `baseUriDomains`.